# How to label, identify and measure sessions on a Claude Code self-hosted runner

These steps use options that Claude Code 2.1.328 (November 19, 2026) added or changed for self-hosted runners and their orchestrator, the process started with `claude self-hosted-runner orchestrator`.

1. **Label the session.** Pass `--metadata key=value` to `claude --environment`. A label such as `--metadata team=search` is meant for the `spawn-runner` hook.

2. **Hand the label to the hook.** Use `--hook-label` on `claude self-hosted-runner orchestrator` to choose which session labels are given to the `spawn-runner` hook.

3. **Read the session UUID.** The release changed the runner to set both `CLAUDE_RUNNER_SESSION_UUID` and `CLAUDE_CODE_REMOTE_SESSION_UUID`. Both variables are present for the session itself and for its `checkout`, `post-session` and `spawn-runner` hooks.

4. **Name the repository folder if needed.** At `--capacity 1`, `--repository-folder` names the folder that sessions use for a repository, in place of its path under the base folder, which can't be a symbolic link. Runners at `--capacity 1` were also changed to refuse a session earlier when the path of a repository it pushes to is a symbolic link.

5. **Watch the two new orchestrator metrics.**

```text
claude_code_self_hosted_orchestrator_session_queue_wait_by_reason_seconds
claude_code_self_hosted_orchestrator_sessions_given_up_total
```

The first appears in the orchestrator's `/metrics` and lets you tell the wait of a re-opened session from the wait of a new one. The second counts, by cause, how often Anthropic gave up starting a runner for a session.